**Our plugin bundle now says In review in the Claude directory portal. Who's reviewing it, and where will the verdict show up?**

An Anthropic reviewer is checking the listing. That's what **In review** means for a plugin bundle in the Claude directory developer portal at claude.ai/directory/manage. The reviewer's decision appears on the plugin's page, so that's the place to look.

If the version was held, the card under the status names the category it's held for, which tells you what kind of issue it is waiting on. Anthropic acts next while the status reads **In review**, and nothing is waiting on you. Review time isn't fixed, so there's no set date for the decision.